**The Zoom Cobrowse SDK JWT header**

The header of a Zoom Cobrowse SDK JWT (JSON Web Token) has two fields, as shown in the Cobrowse authorization reference of the partner-built Zoom plugin in Anthropic's knowledge-work-plugins repository. The `alg` field is `HS256`, the algorithm that signs the token, and the `typ` field is `JWT`.

```json
{
  "alg": "HS256",
  "typ": "JWT"
}
```